**Sealed Safety Data during a move between buckets**

Sealed Safety Data, which an Enterprise Frontier Safeguards (EFS) workspace sends to its customer-owned bucket, doesn't switch destinations the moment you save a new bucket. For a while, new Sealed Safety Data can continue to land in the old bucket, and that holds even once the new bucket has started to receive objects. Leave the old bucket in place and leave Anthropic's access to it intact, since removing either one early can cost you new data. EFS on Claude Platform is in beta.